Adaptive thinking is always on in Claude Opus 5.6, and it can't be disabled. A Messages API request either omits `thinking` or sets its type to `"adaptive"`, and thinking is active in both cases; breaking that rule can return a 400 error. This is a change for code migrating from Claude Opus 5, 4.8, 4.7, 4.6, 4.5 or 4.1, or from Claude Sonnet 5. To get less thinking, lower the effort level.